A 401 Unauthorized response from the Claude Compliance API means that the request carried a recognized type of key that failed to authenticate. The two key types concerned are the Compliance Access Key (prefix `sk-ant-api01-...`) and the Admin API key (prefix `sk-ant-admin01-...`). In the JSON body, `error.type` is `authentication_error`, and the message says whether the key is invalid, deactivated or expired. Scope problems are reported differently: when the key is valid but carries the wrong scopes, the response is 403 Forbidden.